The PHI restriction for Enterprise Frontier Safeguards (EFS, beta) on Google Cloud's Agent Platform has two parts. First, EFS must not be used for Claude traffic that includes protected health information (PHI). A Business Associate Agreement (BAA) with the cloud provider does not lift that rule. Second, a BAA with Anthropic affects eligibility itself: when a company has one, EFS is not currently available for its organization on this platform.